A data scientist is experimenting with the sales questions that a store-management assistant can take on. He wants to try a different model for the number-crunching and to give it a sandbox. In the ACME retail example of Anthropic's anthropics/commerce-agents repository, the place to look is `api/agent_config.py`, which holds the two agent configs, one for the storefront and one for the merchant portal.

Analysis is already turned on there, so he does not need to enable it. Two settings adjust it. `MERCHANT_ANALYSIS_CODE_EXECUTION=1` adds the hosted sandbox. `MERCHANT_ANALYSIS_MODEL` overrides the model used by the analysis delegate, the component that analysis work is handed to. For his experiment he sets the first to `1` and puts his chosen model in the second.